**The organization profile in Linked billing (beta) when each person already has a user profile**

An organization profile is a user profile that stands for a customer's whole Claude organization, not for one person. Claude Platform's Linked billing beta, which bills Claude API requests to a customer's Claude organization, lets just one profile link any given organization. That limit matters if your product already keeps a profile per person and, say, five of those people work for the same customer: their five profiles can't all be linked. Anthropic's recommendation is to add a sixth profile for the organization and have the customer link that one.